**Test plan: invite functions and key scopes in Claude Enterprise**

These cases check a Python SDK wrapper around the invite endpoints of the Admin API. They use three Enterprise Admin API keys with different scopes, the permissions that a key carries. Key R has `read:members`, key W has `write:members`, and key WG has `write:members` plus `write:rbac_groups`.

The full call under test sends an invitation email, so use addresses that you control:

```python
client = anthropic.Anthropic()

invite = client.organization.invites.create(
    email="newhire@example.com",
    role="managed",
    rbac_group_ids=["rbac_group_01UvWxYzAbCdEfGhIjKlMn"],
)
print(invite.id, invite.status, invite.expires_at)
```

1. **Full call, key WG.** The invite is created, and its ID, status and expiry print.
2. **Full call again, key WG.** Expect 400, since the address now has a pending invite. Check that the error names that invite.
3. **Address of a current member, key WG.** Expect 400 naming the existing resource.
4. **New address, `role="user"`, no groups, key W.** This succeeds, because `write:members` alone is enough.
5. **New address, `role="managed"`, no groups, key W.** The key is insufficient, as the `managed` role also needs `write:rbac_groups`.
6. **New address, `role="user"`, one group ID, key W.** The key is insufficient again, because any non-empty `rbac_group_ids` needs the same extra scope.
7. **Any other role.** The wrapper rejects it, since only `user` and `managed` are allowed.
8. **Reads, key R.** `GET /v1/organizations/invites` and `GET /v1/organizations/invites/{invite_id}` both work.
9. **Writes, key R.** The key covers neither `POST /v1/organizations/invites` nor `DELETE /v1/organizations/invites/{invite_id}`. Withdraw the pending test invites with key W.